**`display: "summarized"`**

`display: "summarized"` is the opt-in, placed inside the Claude API `thinking` parameter, that makes thinking text come back in the response. It is needed on Fable 5/5.1/5.2, Mythos 5/5.1/5.2, Opus 4.7+ and Sonnet 5+, where `display` defaults to omitted and the thinking text is empty. With adaptive thinking in the TypeScript SDK, the field reads:

```typescript
thinking: { type: "adaptive", display: "summarized" },
```